# Fixed Choices, Alternative Types and Field Notes in Ruby Schemas

A schema often has to say more than "this field is a string". Structured outputs, a stable Claude API feature supported on models such as `claude-opus-5-6` and `claude-sonnet-5-6`, makes Claude answer in JSON that follows a schema. The Claude Ruby SDK derives that schema from a subclass of `Anthropic::BaseModel`. Consider a class for entries in a garden journal:

```ruby
class Observation < Anthropic::BaseModel
  required :season, Anthropic::EnumOf[:spring, :summer, :autumn, :winter]
  required :rainfall, Anthropic::UnionOf[Float, String]
  optional :remark, String, doc: "what the gardener noticed that day"
end
```

All three lines share one grammar. The first word, `required` or `optional`, opens the declaration. A symbol names the field and a type follows. Keywords such as `doc:`, or `min_items:` and `max_items:` for arrays, come after the type on the same declaration.

**Enums.** An enum is a field restricted to a set of permitted values. `Anthropic::EnumOf` lists those values between its brackets, so `season` is limited to the four symbols shown.

**Unions.** A union is a field that may have one of several types. `Anthropic::UnionOf[T1, T2]` is mapped to the JSON Schema keyword `anyOf`. In the example, `rainfall` can be a number or a piece of text.

**Descriptions.** The `doc:` keyword attaches a description to the field, which makes the generated schema more informative. Developers who also work in PHP should note the different spelling there: the Claude PHP SDK has the `#[Constrained]` attribute, whose `description` argument is sent in the schema, as in `#[Constrained(description: 'Age in years')]`.